Allowing real-time inference while blocking batch processing is the kind of per-action control that an administrator of Claude Platform on AWS can write in standard IAM syntax. The blocking part looks like this:

```json
{
  "Effect": "Deny",
  "Action": [
    "aws-external-anthropic:CreateBatchInference",
    "aws-external-anthropic:GetBatchInference",
    "aws-external-anthropic:ListBatchInferences"
  ],
  "Resource": "*"
}
```

Rules like these, which can also target specific workspaces, make up a custom policy. Its author takes on one extra duty: granting both `sts:TagGetWebIdentityToken` and `sts:GetWebIdentityToken`, since a missing one produces a 403 `permission_error` that names the denied action. Where a common access pattern fits, AWS's own managed policies are available instead.